A compiled grammar in the Claude API's cache is stored separately from the messages it was used with, and it doesn't receive the same protections for protected health information (PHI) that prompts and responses do. These grammars are built from the JSON schemas you supply for structured outputs and for tools with `strict: true`. For that reason PHI is barred from the schema definition: keep it out of property names, `enum` values, `const` values, and the regular expressions given in `pattern`.